**Q: Before growth-pulse suggests changing an ad budget, what does it check?**

The growth-pulse skill in Anthropic's small-business plugin tells Claude to always check cost per lead against spend before recommending a budget change, and that applies to cuts as well as increases.

When spend and cost per lead are climbing together, the channel is saturating, meaning it is running out of audience. The skill's example of a good answer for that case holds the budget flat and fixes creative first:

```
Paid-social volume is up but cost per lead rose from USD 31 to USD 68 as spend tripled.
That's saturation, not scale. Hold budget flat and fix creative before adding
more — another 50% of budget likely buys leads at USD 90.
```